Trying the Kubernetes deployment of a Python Claude Agent SDK agent requires no cloud account, since the whole tier from the Claude Cookbook recipe "Hosting your agent" works on a local kind cluster. Requests keep the `curl -N POST /sessions/{id}/messages` form used on Docker and Modal, but they go to the gateway on port 8080 and include an `Authorization: Bearer <token>` header. Tokens for the demo tenants alice and bob are printed by the script that starts everything, `kind-quickstart.sh`:

```bash
cd hosting/kubernetes
ANTHROPIC_API_KEY=sk-ant-... ./kind-quickstart.sh
```